**How do I clean up a memory store that someone archived? Terraform seems to have forgotten about it.**

It has stopped managing it. Once a memory store is archived outside Terraform, the Anthropic Terraform provider no longer manages that `anthropic_beta_memory_store`. A later `terraform destroy` succeeds, yet the archived store stays in place, along with any documents still inside it. A successful destroy therefore doesn't confirm that the data was removed.

Cleanup happens through the API in two steps. First, list your memory stores with `include_archived` to find the archived store's ID. Second, delete the store by that ID, which is how you remove both the store and its remaining documents.